Priya maintains a PHP invoicing app that sends supplier PDFs to Claude. Her team had a rule against shipping on beta features, so she kept postponing the work on uploaded files and reusable Skills. She needed to know which SDK release cleared that rule.

The answer was version 0.43.0 of the Anthropic PHP SDK (anthropics/anthropic-sdk-php), released on 2026-08-20. It marked the Files API and the Skills API as generally available (GA), meaning out of beta. Priya's step was to upgrade to 0.43.0 or later and call the GA services, `$client->files` and `$client->skills`.

The same release added computer use and browser use toolsets, along with tool configuration for Claude Managed Agents toolsets. A PHP project pinned to 0.42.0 or earlier predates all of these additions.